**No PKI team here. Are the tunnel cert rules going to block us?**

*We're three developers. All the X.509 extension talk around MCP tunnels worries me a bit.*

You can skip those rules unless you issue certificates from your own PKI. For MCP tunnels on Claude Platform (research preview), the setup component, which is the `setup` binary shipped inside the `mcp-proxy` image, generates compliant certificates automatically. It produces two:

| Certificate | Key | Validity |
| --- | --- | --- |
| CA | ECDSA P-256 | 5 years |
| Server | RSA 4096-bit | 90 days |

The server certificate has a wildcard Subject Alternative Name (SAN), which covers all of the tunnel's routes. Its 90-day validity is the shorter lifetime to plan around; `setup renew-cert` issues a new one signed by the stored CA.